The matter-workspace skill, which manages per-client workspaces in the ai-governance-legal plugin of Anthropic's claude-for-legal repository, gives Claude two standing safeguards. It tells Claude never to read across matters unless `Cross-matter context` is `on` in the practice-level CLAUDE.md, the file containing the practice profile. It also tells Claude to show the user what changed and to confirm before writing.